Midway through a long, asynchronous job, a user may ask a Claude Fable 5 agent a question and expect a direct reply while the work keeps going. Tool inputs are never summarized, so a message passed as a tool's input arrives intact, and the turn does not end. Anthropic recommends building this as a client-side send-to-user tool. Pair it with a system prompt instruction to call it, since the definition alone is not sufficient, and keep narration and internal reasoning out of it.